Section 10.1.2 of the FDA clinical protocol template, an asset of the clinical-trial-protocol skill in Anthropic's anthropics/healthcare repository, sets out the Principal Investigator's duty when a study is prematurely terminated or temporarily suspended. The Principal Investigator (PI) will promptly inform study participants, the Institutional Review Board (IRB) and the sponsor, and provide the reason(s). For handling enrolled participants after a premature termination, the template refers authors to Section 7, Study Intervention Discontinuation and Participant Discontinuation/Withdrawal.